Felix is about to close his laptop after building an agent for his wine distribution business. He has three last questions: where to find the agent tomorrow, how to rebuild it elsewhere, and how to check on it later.

The final line of the `wrap-up` skill in anthropics/launch-your-agent answers all three, and the skill limits it to one short line. Everything in his Claude Managed Agent build lives in his Console, at platform.claude.com → Managed Agents, in the workspace of his API key. The project folder recreates the agent anywhere by way of `LAUNCH.md`. And he can rerun `/wrap-up` in Claude Code whenever he wants a fresh picture. The skill labels this step "Last words", and it comes after the hygiene sweep, the cleanup pass over sessions, dates and the key.